**Q: Claude Code told me a "permission check expired before it ran". Does that mean my permission settings were reset or I lost an approval rule?**

The message concerns the approval record for one pending operation. The full reason is `its permission check expired before it ran (too many concurrent file operations). Retry.` Claude Code had checked the path's permission rules and recorded the approval, but with many file operations happening at once it evicted that record before the tool got to use it. Without the record, it refused the operation. Trying again triggers a fresh permission check. The refusal reaches Claude as the tool result, so usually you don't have to do anything.